For a piano-practice app, each lesson spins up a short-lived container, and the developer assumes an API key must be baked into the image for the Python process to do its job.

It needn't be. With Claude Managed Agents (beta) self-hosted sandboxes, the entrypoint services one already-claimed work item through `EnvironmentWorker.handle_item()`, and the client carries no credential because the worker uses the work secret, a per-session token read from `ANTHROPIC_WORK_SECRET`.

```python
import asyncio, contextlib, signal
from anthropic import AsyncAnthropic
from anthropic.lib.environments import EnvironmentWorker


async def main() -> None:
    async with AsyncAnthropic() as client:
        task = asyncio.create_task(EnvironmentWorker(client, workdir="/workspace").handle_item())
        loop = asyncio.get_running_loop()
        for signum in (signal.SIGINT, signal.SIGTERM):
            loop.add_signal_handler(signum, task.cancel)
        with contextlib.suppress(asyncio.CancelledError):
            await task


asyncio.run(main())
```

The handlers turn a stop signal into cancellation, so changed memory-store files still upload. `ant beta:worker poll --on-work` doesn't set the secret variable, so the spawn script must read it from the work-item JSON on stdin and forward it.